On Friday afternoon, Aiko finishes the first draft of a prompt that has Claude, called through the Claude API, write product descriptions for an online ceramics shop. She wonders what to do before calling it finished.

A developer in her position typically has three options. The first is to test the prompt once and decide it is good enough, which carries a significant risk of breaking in production on unexpected inputs. The second is to test it a few times and tweak it for a corner case or two, which is better but still misses much of what users do. The third is to run it through an evaluation pipeline, meaning automated testing that scores the prompt, and then iterate based on objective metrics.

The third option costs more work and money, and it gives Aiko much more confidence in the prompt's reliability.